**`--print` and `--output-format` in the Claude Code CLI**

`--print`, or `-p` for short, makes Claude Code print its response without entering interactive mode. This way of running is called print mode. A second flag, `--output-format`, specifies the format of what print mode produces, and it has three options: `text`, `json`, and `stream-json`.

```bash
claude -p "query"
claude -p "query" --output-format json
```

The first command prints a response, and the second asks for that response in the `json` format.